The team behind a hotel concierge chatbot on the Claude API labels its speed experiments with whatever comes to mind: "promising", "meh", "maybe later", "done?". A new engineer reading the list cannot tell which changes ended up in the result.

In a measured latency search, where many changes are compared on an eval, the options table limits its Status column to four values:

- kept
- dropped
- can't tell
- not tried

Every lever, meaning each speed-related change that was considered, receives one of these four. The team replaces its informal labels accordingly, and any lever it never ran becomes "not tried" with a reason attached. The short vocabulary matters downstream as well, because the tag placed on each code diff (*measured*, *quality not checked* or *proposed*) is derived from the status and from whether the change has met the eval.